## Finding the organization sign-in on a developer's computer

After a developer signs Claude Code in to an organization that uses the Enterprise Admin Console, the sign-in is saved in a place that depends on the operating system. Windows computers hold it in Windows Credential Manager or in `.credentials.json`, a file in Claude Code's configuration directory. Linux computers use that file. Macs use the Keychain and fall back to the file when a Keychain write is refused. Gateway and Amazon Bedrock proxy sign-ins go to the same place, which is called Claude Code's credential store.